For a token count to describe the Claude API request you will actually send, the counting call and the real call should be given the same values. In TypeScript, that means keeping the system prompt and the message array in variables and passing them, with the same model ID, to both awaited methods. The counting method is `client.messages.countTokens`, whose `model`, `messages` and `system` arguments mirror those of `client.messages.create`.

```typescript
const countResponse = await client.messages.countTokens({
  model: "claude-opus-5-6",
  messages: messages,
  system: system,
});

const response = await client.messages.create({
  model: "claude-opus-5-6",
  max_tokens: 16000,
  system: system,
  messages: messages,
});
```